`analytics.cost.list`, found under `client.beta.organization` in the Python SDK, calls the cost endpoint of the Usage and Cost Analytics API. With the arguments below it returns the data needed to spot Claude Enterprise members whose usage is changing rapidly: daily cost per member over the trailing 2 weeks. Each member appears once for every day on which that member had usage. The results are paginated, and a member's series is complete only after all pages have been read. The Admin API key needs the `read:analytics` scope.

```python
import anthropic

client = anthropic.Anthropic()

cost_rows = client.beta.organization.analytics.cost.list(
    starting_at="2026-06-09T00:00:00Z",
    ending_at="2026-06-23T00:00:00Z",
    time_bucket_width="1d",
    actor_types=["user_actor"],
    group_by=["actor"],
    limit=1000,
)
```